An open source maintainer receives a generated security fix that also renames variables, reshuffles functions and reformats half a file. He cannot tell which lines actually close the hole. Anthropic's guide "Using LLMs to secure source code" (May 27, 2026), about working with Claude Opus on vulnerabilities, advises simplifying generated patches that are too invasive. Its reasoning is that minimal patches are easier to review and less likely to introduce new bugs. The guide suggests prompting for "the smallest change that fixes the root cause—no refactoring, no drive-by cleanups, no reformatting." In the guide's sequence, this simplification comes after an adversarial check, in which a new vulnerability-hunting agent has probed the patch as an attacker to confirm that it is comprehensive.